**Q: Is Zoom RTMS a frontend SDK I can drop into my web app to show meeting controls?**

It isn't. The `zoom-rtms` skill in the partner-built Zoom plugin for Claude flags this under its "Read This First (Critical)" heading: Zoom Realtime Media Streams (RTMS) is primarily a backend media ingestion service, and it is not a frontend UI SDK by itself. The component that does the work is your backend, which receives and processes live audio, video, screen share, chat, and transcript data. For anything the user sees or clicks, the skill points to frontend frameworks or Zoom Apps, leaving RTMS responsible for the media and data.